`bestVariant` and `perfFields` appear in the first draft of an export script for a product description translator built on Claude. The engineer writes camelCase by habit and is also unsure whether her prompt versions will keep the order she listed them in.

Her script is producing `state.json`, the file that the hillclimb eval report's renderer turns into `report.html`. Version 2 of the hillclimb state schema uses JSON, names its fields in `snake_case`, and preserves the order of arrays. The correct spellings are `perf_fields` at the top level and `best_variant` inside `summary`. The format is identified by a top-level `schema` value of `"hillclimb/v2"`:

```json
{
  "schema": "hillclimb/v2",
  "variants": [
    { "id": "baseline" },
    { "id": "v1" }
  ]
}
```

This fragment leaves out the required `metrics` and `examples` arrays. Order matters in `variants`, where the baseline comes first.